A data engineer named Tomás is reading logged Claude Code responses in his log viewer. Some long ones stop mid-sentence, and he wonders whether his collector is cutting them off.

Claude Code itself does the cutting. Tomás set `OTEL_LOG_RAW_API_BODIES=1`, which selects inline mode for the OpenTelemetry event `claude_code.api_response_body`. In that mode the event's `body` attribute holds the JSON-serialized Messages API response, including the id, content blocks, usage and stop reason. Claude Code truncates it at the content limit, which is 60 KB by default, and redacts extended-thinking content.

To find the shortened responses, he can filter on `body_truncated`, which is `"true"` when inline truncation happened. The attribute is absent when nothing was truncated, and it is also absent in file mode, so a filter for a false value won't work. For untruncated bodies, he can switch to `OTEL_LOG_RAW_API_BODIES=file:<dir>`.